**The Holiday 2026 promotion has started, but my Claude usage bar didn't go back to zero. I assumed it would wipe everything. Is it broken?**

It's working as designed, because the Holiday 2026 usage promotion doesn't reset limits automatically when it begins. Whatever you had already used stays on your usage bar. From then on, what you use counts half as much toward your five-hour and weekly limits, so the bar fills half as fast. A limit you had already hit resets as usual, although you can use the promotion's one-time reset if your plan got one. Verified Ultra accounts have no five-hour limit, so for them the offer applies to the weekly limit.